**Q: My district uses a math curriculum that isn't Illustrative Mathematics. What does `k12-lesson-plan-creation` do with that?**

In Anthropic's `k12-lesson-plan-creation` skill, curriculum and subject map one to one: Illustrative Mathematics (IM) goes with math, and OpenSciEd goes with science. Each subject's reference file carries its curriculum's structures and language inline, and a curriculum branch in that file covers a teacher who names or implies that curriculum.

When a teacher uses a curriculum that the subject file doesn't cover, the skill tells Claude to follow the file's "no curriculum named" path. It also tells Claude not to fake curriculum-specific terminology, so the lesson should not imitate the vocabulary of your district's program.